`simple_calculation.py`, the financial metrics script available to the example Chief of Staff agent in Anthropic's claude-cookbooks repository, returns its results as JSON. According to the agent's CLAUDE.md context file, the output has five fields:

- `monthly_burn`
- `runway_months`
- `total_runway_dollars`
- `quarterly_burn`
- `burn_rate_daily`

The script is a quick calculator for runway and burn rate analysis and takes a total runway and a monthly burn as its arguments.